An online-learning company deploys its Claude Enterprise MCP tunnel stack with Helm and has just pushed a change that sends outbound traffic through an HTTP forward proxy. The on-call engineer wants proof of the route for every replica.

The tunnel client's `doctor` command shows how a client connects to Anthropic. She first waits for the rollout to end and confirms that this list shows no old pod:

```bash
kubectl -n mcp-tunnel get pods -l app.kubernetes.io/component=gateway
```

Then she runs the check on each listed pod, replacing `<pod>` with its name:

```bash
kubectl -n mcp-tunnel exec <pod> -c tunnel-client -- \
  /tunnel-client doctor --config /etc/tunnel-client/config/tunnel-client-config.yaml
```

An install with another name uses it in place of `mcp-tunnel`. A pod passes when both `relay.anthropic.com` hostnames have a `path` line naming the forward proxy and an `auth` line starting with `OK`.